**Q: Is adding a reranker to my RAG system worth it? What do I gain and what do I give up?**

The Claude Cookbook guide "Enhancing RAG with contextual retrieval" (September 13, 2024) describes the expected gain as modest but meaningful. Pass@10, which checks whether the correct chunk is among the first 10 results, rises from 92.34% with contextual embeddings alone to about 95% with reranking. That additional 2-3% cuts retrieval failures from 7.66% to about 5%, which can significantly improve user experience in production systems.

The cost is query latency: reranking adds about 100-200ms per query, depending on the size of the candidate set. These figures apply to the guide's setup, which reranks contextual embedding results with Cohere's `rerank-english-v3.0` on a codebase dataset.